The reply to a successful Claude batch request comes as a list of content blocks, so a Go program that wants a plain string has to extract it. It loops over the message content, tests whether each block is a text block, and gathers the `Text` values. In the Anthropic Go SDK for the Message Batches API, that test on the content of an `anthropic.MessageBatchSucceededResult` is `block.AsAny().(anthropic.TextBlock)`.

```go
func replyText(r anthropic.MessageBatchSucceededResult) string {
    out := ""
    for _, block := range r.Message.Content {
        if text, ok := block.AsAny().(anthropic.TextBlock); ok {
            out += text.Text
        }
    }
    return out
}
```